**Where the 80 seconds come from**

Eighty seconds is the default time a Claude Code self-hosted runner reports needing after `SIGTERM`. Sixty of them allow for the `post-session` hook and come from `--post-session-hook-timeout-sec`. Five cover terminating session processes, through `--session-stop-grace-sec`. Fifteen are fixed headroom. The wait for running turns contributes nothing by default, since `--drain-wait-sec` is 0. The total grows by another 30 seconds when `--push-outcome-on-release` is set, giving 110 if nothing else changes. A runner is the process executing cloud sessions in a self-hosted environment, a public beta for Team and Enterprise plans.